**Post-incident review: a staging rollout from Claude Opus 4.6 to Claude Opus 5.6**

*Summary.* A report generator built on the Messages API ran on Claude Opus 4.6 behind an internal gateway, a proxy that adjusts request settings according to the model ID. An engineer replaced `claude-opus-4-6` with `claude-opus-5-6` in staging, and calls began to fail with 400 errors.

*Why a one-line change failed.* A request that is valid on the current model can be invalid on Claude Opus 5.6, so a new ID alone isn't a migration. Two settings in the service were at fault:

1. It sent a thinking budget, which Claude Opus 5.6 rejects.
2. It sent `temperature`. Claude Opus 5.6 rejects the sampling parameters `temperature`, `top_p` and `top_k`.

*The gateway's part.* After both settings were deleted from the service, errors continued. The installed gateway release didn't recognize the new ID and added a sampling parameter of its own. A framework or gateway that adapts requests by model ID can fail in either of two ways with an ID it doesn't know: it can refuse the ID, or it can send settings that Claude Opus 5.6 rejects.

*A behavior change found along the way.* Some report types had run without thinking. On Claude Opus 5.6, thinking is always on. A request omits `thinking` or sets its type to `"adaptive"`, and adaptive thinking applies in both cases. Lowering the effort level is the way to get less of it.

*Actions.* The team moved to a gateway release that recognizes `claude-opus-5-6`, removed the rejected settings, and noted that a sibling service on Claude Opus 4.5 must also drop prefill, meaning a prefilled assistant turn at the end of `messages`.